**Q: Before I put Claude Tag automation on our roadmap, is that API generally available, and who can use it?**

It's still a beta. The Claude Tag API, which manages Claude Tag settings for Slack channels and workspaces, sits under the beta header `experimental-claude-tag-2026-10-21`. Access is limited to Claude Enterprise organizations, so confirm that your organization is on Claude Enterprise before you schedule the work. No other kind of organization can use it. In the Python SDK, the beta status shows in the method path: channel calls live under `client.beta.organization.claude_tag.slack_channels`, and workspace calls live under `client.beta.organization.claude_tag.slack_workspaces`.